`defer_loading: true` has two valid homes under the Claude API beta `inline-tools-2026-09-15`. On an entry in `tools`, it suits a tool that is already known at the first request and is shown later by reference. Inside the `definition` of a `tool_addition` block, it defers a tool added by value later on; such a definition must not carry `cache_control`.

```json
{
  "type": "tool_addition",
  "tool": {
    "type": "tool_definition",
    "definition": {
      "name": "convert_units",
      "description": "Convert a value between units.",
      "input_schema": {"type": "object"},
      "defer_loading": true
    }
  }
}
```